**No errors in production yet. Can we close the migration ticket?**

*Our agents have called the Claude API from limited sandboxes for weeks with zero failures. My manager says we're unaffected.*

Keep the ticket open, because clean logs don't settle it. Under the Claude API restrictions on cloud sandboxes with `limited` networking in Claude Managed Agents (beta, header `managed-agents-2026-04-01`), some errors reach sandboxes in stages. A call that succeeds today might still need to move out. Also, before December 14, 2026, the API accepts many of the covered calls. Judge each call by what it does and which Claude organization owns its key: for instance, does it create or update agents or sessions, change memory stores, or use another organization's credential? Move the affected calls before that date.